**`tools.mcp_toolset.configs.name` in `anthropic_beta_bedrock_agent`**

`name` is the only required attribute of an entry in `tools.mcp_toolset.configs`, the list of per-tool overrides for an MCP server's tools. It belongs to `anthropic_beta_bedrock_agent`, the Anthropic Terraform provider's resource for a Managed Agents agent on Amazon Bedrock. The value is a string of 1-128 characters that names the MCP tool to configure. In the example, the server and tool names are placeholders.

```terraform
tools = [{
  mcp_toolset = {
    mcp_server_name = "example_server"
    configs         = [{ name = "example_tool" }]
  }
}]
```